Leaving the event loop at the first idle event after an interrupt can be premature in Claude Managed Agents: that idle may only signal that the session needs something from the client. The TypeScript client (beta sessions API) therefore reads on past any idle whose stop reason is `requires_action`, and exits on any other `session.status_idle` or on `session.status_terminated`.

```ts
const stream = await client.beta.sessions.events.stream(session.id)
await client.beta.sessions.events.send(session.id, {
  events: [{ type: 'user.interrupt' }],
})
for await (const event of stream) {
  if (event.type === 'session.status_terminated') break
  if (event.type === 'session.status_idle') {
    if (event.stop_reason.type === 'requires_action') continue
    break
  }
}
```